A product manager at a developer-tools company keeps hearing that each prospect has wired up its AI agents differently, and she doubts that a cleaner interface alone will win them over. HumanLayer reached a similar conclusion. Through Q1 2025, its team ran extensive customer discovery, talking to dozens of engineering teams building AI agents, and found a gap in the agentic development loop that it hadn't accounted for. "Every team had rolled their own agent architecture," Dexter Horthy explained in Anthropic's November 2025 article on Y Combinator startups using Claude Code. "We realized we couldn't just build a better API–we needed to help establish the patterns and principles that would let the ecosystem mature." That conclusion led Horthy to document the team's learnings in a guide called "12-Factor Agents."